A program that never reads a call's permission outcome has no step at which it could hold a tool back. In Claude Managed Agents (beta, header `managed-agents-2026-04-01`), such a program sees an `agent.custom_tool_use` event, which announces that the agent has called a custom tool, and starts the tool's code at once. That design carries a condition: every tool it launches this way has to be set to `always_allow`. A custom tool that was created through the API and left at its default meets the condition, while a tool on any other setting doesn't.